**One slow connect to a local MCP server, then none for 7 days**

A local (stdio) MCP server that ignores the newer protocol check costs Claude Code one slow connection. From version 2.1.292 (October 6, 2026), Claude Code remembered that server for 7 days and used the older connection method with no wait. The same release began negotiating protocol version 2026-07-28 by default for stdio servers on all installs, Bedrock, Vertex and Foundry among them. To opt out of that negotiation, set:

```
MCP_PROTOCOL_NEGOTIATION=legacy
```